Diego is building a virtual classroom where students appear together in one shared scene. He found the interface he needs in the headers, but searching for a getter with the same name turns up nothing.

In the Zoom Meeting SDK, immersive view and scenes belong to the Windows-only `ICustomImmersiveController`, and its getter is `GetMeetingImmersiveController()`. The word "Custom" appears only in the interface name. This controller has a Level 3 helper one step below it, which the Zoom plugin's singleton hierarchy guide shows as `ICustomImmersivePreLayoutHelper`.

```cpp
ICustomImmersiveController* immersiveCtrl = meetingService->GetMeetingImmersiveController();
```

The same kind of name mismatch appears in another Windows-only object. `IZoomRealNameAuthMeetingHelper`, which handles China real-name authentication, is obtained with `GetMeetingRealNameAuthController()`. The interface ends in "Helper" while its getter ends in "Controller".